**Limiting sandbox connections to a list of hosts**

Restricting a self-hosted Claude Managed Agents (beta) sandbox to a chosen set of hosts on port 443 is possible with the `cma-sandboxes` Helm chart on one kind of cluster: Google Kubernetes Engine (GKE) running Dataplane V2. There you write the hostnames into `egress.fqdnGke.hosts` and set `egress.mode` to `fqdnGke`. On Amazon EKS, any other Kubernetes cluster, or GKE without Dataplane V2, the chart offers only its default mode, which lets sandboxes reach the public IPv4 internet.